**A pairing session: changing course mid-conversation on the Claude API**

Noor and Felix were extending a coding agent built on the Claude API. When a task moved from planning to implementation, the agent needed new instructions and a different effort setting.

"I'll overwrite `system` at the handoff and set the top-level effort to the new value," Felix said.

Noor objected. The agent depended on prompt caching, which lets calls reuse an already processed prefix and start answering sooner. "Editing something we've already sent can restart that cache. So can changing a request setting, the tools or the model. We want a steady configuration and a history that we only ever append to."

"The instructions still have to change."

"Then add a mid-conversation system message. It goes after what's there, and `system` stays as it was."

Felix asked about effort. Noor explained that this has an append-only form as well: per-message effort. A top-level change alters a request setting partway through and risks the restart, so the per-message form is the one to use.

While they read the loop, Felix found a helper that rewrote earlier turns before each call. Noor saw two problems in it. The rewrite could restart the cache like any other edit to sent content. In addition, the Claude API checks certain edits to conversation history under preserved thinking, so code like this helper may need migrating to preserved thinking. They made a ticket to find out which edits are checked and whether the helper's rewrite was one of them.